Less food and more need describe conditions in central and eastern Ohio in Anthropic's case study. The number of people asking for help has nearly doubled compared to before the pandemic, just as SNAP changes and disruptions to federal and state funding have landed. Meanwhile the surplus that once flowed to food banks is shrinking. Grocers' improving supply chain management and demand forecasting are the reason, according to Nick Davis, Chief Innovation Officer at Mid-Ohio Food Collective.